Formulas, charts and page layout are examples of the details that Claude keeps intact when it handles office documents and PDFs held in Box. This applies to supported Word, Excel, PowerPoint and PDF files. The claim comes from the Claude marketplace listing for the Box connector, the integration that gives Claude access to enterprise content in Box.